Kwame maintains an internal admin panel for a utility company's call center. Supervisors have asked to browse, add, edit and retire the templates kept for agent accounts from that panel, and he has to decide which permissions the panel requests.

These are Zoom Contact Center user templates. The scope reference `granular-scopes.md`, part of the Zoom plugin for Claude in Anthropic's knowledge-work-plugins repository, gives each action an OAuth scope, the permission string an app needs for a call:

```
contact_center:read:user_templates:admin     get and list
contact_center:write:user_templates:admin    create
contact_center:update:user_templates:admin   update
contact_center:delete:user_templates:admin   delete
```

Getting one template and listing them share the read scope, so five endpoints need only four scopes. A browse-only version of Kwame's panel needs the first line alone, and the full version needs all four.